A task such as "optimize website performance" doesn't say when the work is finished. A developer can settle that by listing criteria: all images must be lazy loaded, nothing may block rendering, and the Lighthouse score must exceed 90. That list is a rubric, and a grader checks the result against it. Claude Managed Agents groups rubrics and graders under the name outcomes.